A useful starting point, not finished work, is the target of a single round with AI on a real task. Two notes come before AI is opened: which of Delegation, Description, Discernment, and Diligence the task involves, and what output would count as "good enough." Claude Academy's AI Fluency for Builders course sets out this sequence as "Try one," the second part of its exercise on the 4D Framework for AI Fluency.